# Decision Guide: Where a Small Organization Should Look Harder

Several recommendations in the grant-rfp-writer skill, part of Anthropic's Small Business plugin, point to places and steps that favor a small organization or that others overlook. The judgments below are the skill's own.

**You are searching federal contracts and get too many results.** SAM.gov, the central federal contract opportunity system, searches by NAICS, set-aside type, agency, place of performance and posting date. Reach for the set-aside filters, which the skill rates as the highest-value ones for a small business.

**You want federal work with better odds than bidding as the prime contractor.** Look at the subcontracting pages of large primes. They carry small-business subcontracting obligations and publish opportunities, small businesses consistently under-work those pages, and the win rate is often better.

**Federal grant money seems a poor fit.** Try state and municipal portals, which are smaller, less competitive and frequently better suited to a small organization. Corporate and community foundations run local giving programs too, and these are often relationship-driven rather than competitive.

**You need to know what a foundation actually funds.** Use a foundation directory such as Candid, and read the foundation's 990s. They are public and show exactly who was funded, for how much, and for what. The skill calls this the highest-signal free research available in the nonprofit space.

**You lost a federal bid.** Ask for the debrief. It is usually available on request, and most small businesses never take it, even though it is the only place the actual scoring can be seen.